Different kinds of disputes pull in different people inside a company. An employment matter brings in an HR partner, reputational risk brings in a comms contact, and a data or cyber matter brings in the CISO. A business lead is listed without any such condition, and there is room for other stakeholders. The names come from the landscape recorded in the plugin's CLAUDE.md, and they are gathered in the internal owners step of `/matter-intake`, a litigation-legal plugin skill in anthropics/claude-for-legal.